An astronomy club's webmaster wants one script that asks a stargazing-guide agent a question and shows the answer as it arrives. The agent runs on Claude Managed Agents (beta), and `$SID` holds an existing session ID.

The `ant` CLI's stream-before-send loop does this in five steps, and it requires `ant` 2.14.1 or later plus `jq`. Process substitution holds the event stream on a file descriptor so that the script can continue. The script then pauses, sends the kickoff, reads events and releases the descriptor:

```sh
exec {stream}< <(ant beta:sessions:events stream --session-id "$SID" \
  --transform '{type,text:content.#(type=="text").text,err:error.message}' --format jsonl)
sleep 1
ant beta:sessions:events send --session-id "$SID" > /dev/null \
  --event '{type: user.message, content: [{type: text, text: "Plan tonight"}]}'
while IFS= read -r -u "$stream" event; do
  case $(jq -r .type <<<"$event") in
    session.status_idle|session.status_terminated) break ;;
    agent.message) jq -r '.text // empty' <<<"$event" ;;
  esac
done
exec {stream}<&-
```

Opening comes first because the stream delivers only events emitted after it opens.